# How thinking works in the Anthropic Go SDK

Thinking is Claude's internal reasoning before it answers. In the Anthropic Go SDK, a request turns it on through the `Thinking` field of `anthropic.MessageNewParams`. The response content then holds one or more `ThinkingBlock` items, and the final `TextBlock` with the answer comes after them.

For Claude 4.6+ models the recommended mode is adaptive thinking, where Claude decides dynamically when to think and how much. That covers Fable 5/5.1/5.2, Mythos 5/5.1/5.2, Opus 4.6+ and Sonnet 4.6+. Developers pair it with the `effort` parameter to trade cost against quality.

The `Thinking` field takes a union type, `ThinkingConfigParamUnion`, in which one variant is set. No `ThinkingConfigParamOfAdaptive` helper exists, so the adaptive variant is written as a struct literal and passed by address:

```go
adaptive := anthropic.ThinkingConfigAdaptiveParam{Display: anthropic.ThinkingConfigAdaptiveDisplaySummarized}
params := anthropic.MessageNewParams{
    Model:     "claude-opus-5-6",
    MaxTokens: 16000,
    Thinking:  anthropic.ThinkingConfigParamUnion{OfAdaptive: &adaptive},
    Messages: []anthropic.MessageParam{
        anthropic.NewUserMessage(anthropic.NewTextBlock("How many r's in strawberry?")),
    },
}

resp, err := client.Messages.New(context.Background(), params)
if err != nil {
    log.Fatal(err)
}

for _, block := range resp.Content {
    switch b := block.AsAny().(type) {
    case anthropic.ThinkingBlock:
        fmt.Println("[thinking]", b.Thinking)
    case anthropic.TextBlock:
        fmt.Println(b.Text)
    }
}
```

Because reasoning and answer arrive as separate block types, the loop uses a type switch on `block.AsAny()`. Reasoning text lives in the `Thinking` field of a `ThinkingBlock`, and the answer lives in the `Text` field of a `TextBlock`.